Quickchat AI, a Claude marketplace plugin for customer support AI Agents, includes tools for reviewing how the agent is doing. Its listing says a user can review the agent's conversations, its CSAT (customer satisfaction) and its handoffs, and can triage what needs a human. All of this review and triage work happens without leaving Claude.